**Did Pratham actually compare models before picking Claude for its testing system, or was it Claude by default?**

Pratham compared them. The education nonprofit chose Claude for its Anytime Testing Machine, a practice assessment and feedback system, after running evaluations across multiple models. Sravana Chandra, AI Lead at Pratham, gave two reasons. The first was performance: "Claude did consistently well across tasks including question generation, checking the quality of generated questions, grading, and feedback." The second concerned the developer. In Chandra's words, "This, along with Anthropic's focus on safety and responsible AI, led us to choose Claude over other LLMs."